An immunologist suspects that T cells and tumor cells in her tissue sample sit among different kinds of neighbors, and she wants to test it. With a trained resolVI spatial model, the step for this is niche abundance analysis, which examines how cell type neighborhoods differ. The scvi-tools skill in Anthropic's Bio-Research plugin (repository anthropics/knowledge-work-plugins) describes it in its spatial transcriptomics reference, along with one requirement: a spatial neighbor graph must exist first. She builds it with squidpy using `coord_type="generic"`, then calls `differential_niche_abundance` with the label column `resolvi_celltype`, two groups, and `neighbor_key="spatial_neighbors"`.

```python
sq.gr.spatial_neighbors(adata, coord_type="generic")

niche_results = model.differential_niche_abundance(
    groupby="resolvi_celltype",
    group1="T_cell",
    group2="Tumor",
    neighbor_key="spatial_neighbors"
)
```